With prompt caching, the Claude API avoids reprocessing prompt content that it has already handled on an earlier call, which lowers both cost and latency. Typical content is a large system prompt, a document or a conversation history. Two operations are billed. A cache write is charged when the content is first stored, and a cache read, also called a hit, is charged when a later request retrieves it. Both prices are set relative to the model's base input price, and the price of a read differs by model.